**Controlling which hosts a managed agent can reach**

If you know ahead of time which hosts a managed agent on Claude Platform needs, you can confine its sandbox and its web tools to exactly those. Put them in `allowed_hosts` and choose `limited` networking for the environment. For offline work like counting the lines of a file, name no hosts at all:

```python
import anthropic

client = anthropic.Anthropic()
environment = client.beta.environments.create(
    name="line-counter-env",
    config={"type": "cloud", "networking": {"type": "limited"}},
)
```

That example uses the Python SDK's beta namespace. Only an agent that has to visit sites nobody can list beforehand calls for `unrestricted` networking.